**Q: What is `mcp-proxy` asking for when the Claude Enterprise MCP tunnel setup talks about a trusted CA, and can the stack generate it for me?**

`mcp-proxy` is the proxy in the tunnel stack. It needs a server certificate issued by a certificate authority (CA) that the tunnel trusts.

The stack can generate both pieces. Its setup component creates the CA and the server certificate, then adds the CA to the tunnel through the tunnel certificate API. That API is in beta. Adding the CA this way takes a setup token, which an Owner creates in claude.ai.

On this route the CA key is in the deployment. If that doesn't fit, or the deployment can't have a setup token or access to `api.anthropic.com`, use your own certificates.